A research software engineer has installed several open-source design and structure-prediction programs on the group's GPU machine. He wonders how Claude will know how to run them there, and how many configuration files he will have to author.

For Binder Gauntlet, the miniprotein binder design skill for Claude Code in Anthropic's `anthropics/life-sciences` marketplace, the answer is one file. `TOOLS.md` tells Claude how to call each tool on that particular machine, and it is the only file the user writes. He does not start from a blank page, because the repository includes an example to copy into the working folder:

```bash
cp ~/life-sciences/binder-gauntlet/TOOLS.md.example TOOLS.md
```

That command assumes the repository was cloned to `~/life-sciences`. He fills in the copy with how each tool is called, then moves on to the guide's setup check.